# Decision guide: approvals for Claude scheduled tasks

A scheduled task in Claude Cowork runs recurring work while you're away, so it matters when Claude stops to ask permission.

**First, should the task be scheduled at all?** Don't schedule it if it would open sensitive files, send messages as you, buy something, or take another action that is hard to reverse. These runs happen unobserved.

**Did Claude create the task for you?** Then it starts in Auto, as long as your organization permits that mode. According to the October 1 changelog, those runs used tools without asking first. If you prefer Manual, edit the task and change it. In the legacy interface, where the message box shows **Chat** and **Cowork**, look for **Manually approve** (Manual) and **Automatically approve** (Auto).

**Are you considering Skip all approvals?** Only some scheduled tasks can run in it. Claude doesn't pause for most actions in this mode, and nothing checks those actions automatically. A connector tool you've set to **Always ask** still triggers a question.

**Could something hold up a run?** Review these cases before scheduling:

| Situation | What a run may do |
|---|---|
| A connector tool is set to **Always ask** | Wait for your answer or finish without the tool |
| Your organization requires approval for a connector tool | Wait for your answer or finish without the tool |
| A site shows a CAPTCHA | Wait for your answer or finish without that site |

An organization's approval requirement can't be waived by you for all scheduled runs, so check the connector tools a task depends on before you set it up.